For months, Tobias has watched Claude run his recipe app on ordinary simulated iPhones beside their chat, and he has never updated the desktop app. Now a client wants the app checked on a folding phone, and he assumes his setup is ready because it already works.

It may be too old. The iOS Simulator pane in Claude Code Desktop, a public beta on macOS that shows an app running in Apple's simulator, needs only Claude Desktop v1.24012.0 or later. Testing on an iPhone Duo simulator has a higher bar: Claude Desktop v4.29.0 or later. A version between those two runs the pane but falls short for the iPhone Duo.

To get current, Tobias opens **Claude > Check for Updates…** and then restarts the app. He also needs Xcode 27.1 or later with its iOS simulator runtime.